What should a customer do about objects building up under `slab-manifest/`, or remaining under `slab/` and `media/`, in an Amazon S3 bucket that a workspace still uses? In the Enterprise Frontier Safeguards (EFS) beta, the answer is to leave them alone, as with everything else Anthropic writes to the bucket. A customer who is deleting the storage destination follows that procedure's cleanup steps instead. Any other customer unable to keep the leftover objects should contact the Anthropic account team.